**Worked example: a solo maintainer applies Anthropic's advice**

Suppose a developer maintains an open-source project alone, in a public GitHub repository, with no security team. Anthropic's article "Preparing your security program for AI-accelerated offense" says that someone in this position faces the same AI-accelerated risks as larger organizations, with simpler actions to take: automatic updates, managed services in preference to self-hosting, passkeys or hardware security keys, and the code host's free security tooling. Here is how the developer handles accounts, the repository and incoming reports.

**Accounts.** The developer sets up passkeys or a hardware security key on every account that supports them. Anthropic's reasons are that SMS codes can be intercepted and passwords get reused, whereas a hardware key cannot be phished.

**Repository tooling.** Because the repository is public, GitHub's Dependabot, secret scanning and CodeQL cost nothing. The developer enables all three, a job that Anthropic says takes minutes. By Anthropic's account, these tools catch a meaningful share of what enterprise tools find.

**Report intake.** The developer publishes a file named `SECURITY.md` that states who to contact and what a reporter can expect after making contact. Anthropic recommends this to open-source maintainers because AI-assisted scanning means they will receive more vulnerability reports than before. Some of these will be valuable and others will be automated noise. A clear intake process helps the developer tell which is which, and it shows good-faith reporters that their work will not be wasted.